Audio from Claude voice mode or dictation stays with Anthropic only when the person chose to share it, an option in Claude for iOS and Android on Free, Pro, Max, and Ultra plans. Declining with "No thanks" on the post-conversation card removes the recording. So does seeing no card at all, except for people who selected "Always allow." A temporary hold, usually under a day, applies while a decision is pending, and an unshared recording is then deleted; that hold belongs to the "Ask each time" mode.